# Timeline: one conversation across an afternoon of sticky routing

A tutoring app streams every request to `claude-fable-5` with `fallbacks` listing `claude-opus-4-8`. It uses server-side fallback, the beta (`server-side-fallback-2026-07-01`) on the Claude API and on Claude Models on Google Cloud (Anthropic managed) that retries refusals on another model.

**13:00.** `claude-fable-5` declines and `claude-opus-4-8` answers. Both attempts ran, so each counts against its own model's rate limits, the declined one included.

**13:20.** The follow-up also sets `fallbacks`, and sticky routing sends it directly to the model that answered before. `claude-fable-5` doesn't run and isn't billed, and only the limits of `claude-opus-4-8` are touched. The settings in that model's `fallbacks` entry apply. Routing is settled before the stream opens, so `message_start` already names `claude-opus-4-8`.

**14:05.** More than an hour has passed since 13:00, but the window of about 1 hour runs from the latest request that sticky routing served, which was at 13:20. This turn can still be routed the same way.

**14:10.** `claude-fable-5` answers this one itself. Nothing is broken: the routing is best effort, and the requested model may run again at any time.

**16:30.** The window has lapsed, and the request goes to `claude-fable-5`.

Because either model may reply, the app checks each finished turn in Python, with `usage` as a dictionary:

```python
def fallback_model(usage):
    for entry in usage.get("iterations") or []:
        if entry["type"] == "fallback_message":
            return entry["model"]
    return None
```

The function returns `claude-opus-4-8` for 13:00 and 13:20, and `None` for 14:10.